**The status notes I get from Claude with `display: "updates"` are really short. If I send them back, is that little line all Claude remembers of its note?**

Claude gets more than the line you see. On the Messages API, with `thinking.display` set to `"updates"` and the `thinking-display-updates-2026-08-18` beta, a progress update (a note Claude writes between tool calls) comes back as a thinking block. The readable text inside that block is only a summary. When the block itself goes back in `messages` on the following request, Claude receives its full note.

So return the original block as part of the whole response. The block is what supplies the complete note, while the visible text is the summarized version that suits a status line.